**Q: I manage a team of engineers and review season is coming. Can Claude help me write the reviews, or would it just produce generic praise?**

Claude Cowork can draft them, and the drafts are built on evidence of what each person did. You get one review draft per report, written against your own career framework, with evidence linked to the claims it makes. That evidence can come from tools you connect to Cowork, such as GitHub for merged PRs and Slack for threads where someone drove a decision. Cowork reads your framework from a working folder you point it at and writes each report's draft back to that folder. In your prompt, ask it to flag where your judgment is needed and to leave the rating to you.